A new platform engineer, Ines, inherited a laptop setup where the model seems to be chosen in three different places, and she can't tell which one wins.

Claude Code accepts a model alias or a model name in five ways. From highest priority to lowest:

1. During a session: `/model <alias|name>` switches immediately, and `/model` with no argument opens the picker.
2. At startup: `claude --model <alias|name>`.
3. The environment variable `ANTHROPIC_MODEL=<alias|name>`.
4. The `model` field in a settings file, which configures the model permanently.
5. `ANTHROPIC_DEFAULT_MODEL=<alias|name>`, the default for new sessions.

Suppose her settings file says `"model": "opus"` and her shell sets `ANTHROPIC_MODEL=sonnet`. The variable ranks above the settings field, so the session starts on Sonnet. Launching with `claude --model haiku` would outrank both, and typing `/model opus` inside the session outranks the flag. `/status` shows the current model.